**Filesystem hooks in the Claude Agent SDK**

Filesystem hooks are hooks defined in `settings.json`, the same ones you configure for interactive Claude Code sessions. The Claude Agent SDK loads them when `settingSources` (`setting_sources` in Python) includes the relevant source. Of the two hook types the SDK offers, filesystem hooks are the best choice for sharing hooks between Claude Code CLI sessions and SDK sessions. This TypeScript option loads the hooks in the project's `.claude/settings.json`:

```typescript
options: {
  settingSources: ["project"]
}
```